Each time a new team at an architecture practice gets its Claude Tag setup, the systems administrator wants his onboarding script to attach the access details as one more step. The Anthropic Python SDK covers this with `client.beta.organization.claude_tag.bundles.credentials`, a beta resource for the credentials that belong to a Claude Tag bundle, the organization resource named by `bundle_id`. It has five methods: `create`, `retrieve`, `update`, `list` and `delete`. The onboarding step needs `create`, which sends POST /v1/organizations/claude_tag/bundles/{bundle_id}/credentials and returns a `BetaClaudeTagBundleCredential`. The other four let later scripts read, change, enumerate and remove credentials. With `client` as the SDK client and `params` as the request parameters:

```python
credential = client.beta.organization.claude_tag.bundles.credentials.create(
    bundle_id, **params
)
```